**Self-test: threshold compaction in the Python SDK**

These exercises concern threshold compaction, a beta Claude Messages API feature that summarizes older context when input tokens reach a trigger value.

**1. List the fields of the edit, with types and defaults.**
`type` is a required string fixed at `"compact_20260112"`. `trigger` is an object defaulting to 150,000 input tokens. `pause_after_compaction` is a boolean defaulting to `false`. `instructions` is a string defaulting to `null`. The edit belongs in `context_management.edits`.

**2. Write a Claude Opus 5.6 request that states the trigger explicitly.**

```python
client = anthropic.Anthropic()
messages = [{"role": "user", "content": "Help me outline a research report"}]
edit = {
    "type": "compact_20260112",
    "trigger": {"type": "input_tokens", "value": 150000},
}
response = client.beta.messages.create(
    betas=["compact-2026-01-12"],
    model="claude-opus-5-6",
    max_tokens=16000,
    messages=messages,
    context_management={"edits": [edit]},
)
```

**3. You add `"pause_after_compaction": True` to `edit`, and compaction triggers. What comes back?**
A message whose only content is the `compaction` block, with the stop reason `compaction`. The exception is a summary blocked by safeguards, where the stop reason is `refusal`.

**4. How does the conversation resume?**
Run `messages.append({"role": "assistant", "content": response.content})`, then call `client.beta.messages.create` a second time with `betas=["compact-2026-01-12"]` and the `compact_20260112` edit. If the pause produced no summary, the original messages must be kept.

**5. What is wrong with detecting the pause through `response.stop_reason == "compaction"` alone?**
It overlooks refusals. Looking for the `compaction` block catches every pause.

**6. A colleague proposes a "conversation so far" panel that displays the summary to end users, noting that the summarization prompt says to omit confidential values. Is that enough?**
It is not. A summary may contain confidential values in spite of such a prompt, so applications should not show it to end users.